**Code review: a finance listener for the Claude Agent SDK email-agent demo**

A contributor to a project based on the email-agent demo (anthropics/claude-agent-sdk-demos) submitted this fragment of a TypeScript listener, a file that responds to email events:

```typescript
const analysis = await context.callAgent({
  prompt: `Analyze this email: ${email.subject}`,
  schema: {
    type: "object",
    properties: { category: { type: "string" } }
  }
});
await context.addLabel(email.messageId, "Finance");
await context.addLabel(email.messageId, analysis.category);
```

**Comment 1, status of the call.** The demo's own Finance Email Labeler offers two options. Keyword heuristics, `checkKeywords(email)` followed by `context.addLabel(email.messageId, "Finance")`, are marked as the current implementation. The version that spawns a Claude subagent through `context.callAgent()` is marked "when callAgent is implemented". Please confirm that the method works in your checkout before dropping the keyword path.

**Comment 2, prompt and schema.** The demo's AI-powered option puts the sender, subject and body in the prompt, while this one sends only the subject. Its object schema has three properties: `isFinance` (boolean), `category` (a string limited to `"invoice"`, `"payment"` or `"statement"`) and `confidence` (number). Schema validation is what keeps AI output type-safe in this pattern, and the submitted `category` accepts any string.

**Comment 3, missing condition.** Both labels are applied unconditionally here. The demo adds them only when this test passes:

```typescript
if (analysis.isFinance && analysis.confidence > 0.8) {
  await context.addLabel(email.messageId, "Finance");
  await context.addLabel(email.messageId, analysis.category);
}
```

That branch follows the demo's principle: nuanced decisions such as categorization go to the subagent, while control flow and email operations stay in TypeScript.

**Comment 4, what already fits.** The change lives in a listener and leaves the core system unmodified, and it combines email operations with AI reasoning. Its executions will be logged with timing and results like any other listener's.